Four tool names, `plaid_debug_item`, `plaid_get_link_analytics`, `plaid_get_usages` and `plaid_list_teams`, appear together on a single plugin page in the Claude marketplace on claude.com. They make up the tool list of Plaid Developer Tools. The same listing says that this plugin enables developers to build agents that fetch Plaid Link conversion insights, usage metrics and Item diagnostics using the Anthropic API.